**Reference: the Glean connector's tools compared with its stated capabilities**

The Glean connector in the Claude marketplace, which works through Glean's Remote MCP server, provides eight tools. Its listing gives the tools by name only and describes the connector's capabilities separately, in prose. The table below sets the two side by side. The pairings are inferred from the tool names, since the listing does not itself assign capabilities to tools.

| Tool | Closest capability described in the listing |
|---|---|
| `search` | Searching all of an organization's connected data sources, such as documents and wikis |
| `code_search` | Searching code repositories, one of the named data sources |
| `employee_search` | Finding employees by name, role or expertise |
| `chat` | No capability in the description matches this name directly |
| `gmail_search` | Accessing Gmail emails |
| `outlook_search` | Accessing Outlook emails |
| `meeting_lookup` | Looking up meeting details |
| `read_document` | Reading specific documents |

Five of the eight names include the word "search": `search`, `code_search`, `employee_search`, `gmail_search` and `outlook_search`. The remaining three are `chat`, `meeting_lookup` and `read_document`.

Email is covered by two tools, one named for Gmail and one named for Outlook. Documents come up twice in the listing's description, first as a data source that can be searched, together with wikis, code repositories "and more," and then as individual items that can be read.